**Q: I'd like our backend to get notified about organization-level changes instead of polling. Which webhook events did the Anthropic Python SDK pick up, and when?**

The starting point was version 1.17.0 of the Anthropic Python SDK (2026-10-20), which added organization webhook endpoints and user profile enforcement events. Three later releases added more events:

- 2.7.0 (2026-11-09) added the `user_profile.program_status_updated` webhook event and accepted it on organization webhook endpoints.
- 2.10.0 (2026-11-17) added events for external key failure and recovery.
- 2.13.0 (2026-11-23) added events for external storage failure and recovery.

An install at 2.13.0 or later postdates all four of these releases.